On her first day, a junior developer named Chloe clones the team repository and starts Claude Code. The team's plugin marketplace isn't registered yet, though the marketplace her IT department configured is already there.

Timing explains the gap. `extraKnownMarketplaces`, the key that registers missing marketplaces, takes effect immediately when it comes from user settings or managed settings. When it comes from a repository's settings files, Claude Code applies it only after the workspace trust dialog. IT's entry is in managed settings and the team's is in the repository, so the team's entry waits until Chloe has been through that dialog.

The allowlist key `strictKnownMarketplaces` works on a different schedule. Claude Code enforces it before network and filesystem operations, and it can be set only in managed settings.